**Two colleagues, one error, different middle text**

Hana runs an internal help desk and sorts tickets by pasting error text into a search box. Two Claude Code tickets look related, but their full messages don't match.

In Claude Code's `Google Cloud authentication failed` and `Microsoft Foundry authentication failed` messages, only that leading phrase is stable. The action hint, the advice in the middle of the line, varies with each person's setup. Hana should therefore group tickets by the leading phrase and then read the hint on each one.

One hint changes the fix entirely. When it says credentials are managed by this environment, the app that launched Claude Code owns the credential. The usual fixes, such as checking IAM roles, rotating a Foundry key or running `az login`, don't apply. The user should retry or contact their administrator. Both messages appear in Claude Code v2.1.273 and later.